**Why a skill's version events may be missing from skill activity types**

If a skill works as a plugin, some of its events in the Claude API's `GET /v1/compliance/activities` feed are not logged under skill types. Someone looking for its new versions under `claude_skill_version_created` needs `claude_plugin_version_created`. Updates to the version members get are under `claude_plugin_served_version_updated` rather than `claude_skill_served_version_updated`. Security scan allowances and revocations are under `claude_plugin_security_scan_override_updated` rather than `claude_skill_security_scan_override_updated`.